**Claude Code's session quality survey**

The session quality survey is the prompt in Claude Code that asks "How is Claude doing this session?" Answering it records the rating and nothing more, and this also holds when the user selects "Dismiss". The rating prompt itself does not collect or store conversation transcripts, inputs, outputs, or any other session data. It differs from thumbs up/down feedback and from `/feedback` reports in that it serves as a simple product satisfaction metric.